**How `extraKnownMarketplaces` sources are matched**

`extraKnownMarketplaces` entries in user or managed settings declare plugin marketplaces for Claude Code, and a marketplace you add under a declared name is compared with its entry. The two sources match when they have the same type and the same value in every field. An entry with a `ref` you didn't pass counts as different. So does a `github` entry when you gave the repository as an `https://github.com/` URL, since Claude Code records that URL as a `git` source.